**Scheduled runs and migrated sessions under the project filter**

*I filtered Compliance API remote sessions by `project_ids[]` and expected every row to say `claude_projects`. Some say `cowork_remote` and one is null. Is the filter leaking?*

No. For a Claude Enterprise project in the new projects experience, the filter on `GET /v1/compliance/apps/sessions/remote` returns more than ordinary conversation and thread sessions:

- Scheduled task runs that happen inside the project conversation or one of its threads.
- Possibly, scheduled task runs with a session of their own, provided they started on or after November 24, 2026.
- Most of the sessions that were moved in from a classic project.

The last two groups retain their own `product_surface`, the field identifying the product that created the session. That explains `cowork_remote`. A `null` value is what a run of a Claude Code scheduled task shows.